**Troubleshooting: the Claude Compliance API won't turn off**

*Symptom A: in a Claude Console organization, an admin can't switch the Compliance API off.*

The Compliance API has one control for both directions, the **Compliance API** toggle used at setup. When that toggle can't be switched off, check whether the organization has Enterprise Frontier Safeguards (EFS). Safety Cases and Access Transparency both need the Compliance API, and for that reason a Claude Console organization with EFS isn't able to turn it off by itself.

*Symptom B: the parent organization turned it off, but a linked organization still has it on.*

In a Claude Enterprise tenant, the parent organization centralizes identity, SSO, and SCIM for its linked organizations. Disabling the Compliance API at the parent leaves it running for linked Claude Console organizations that have EFS. To confirm the state in such an organization, open the Compliance page in the Claude Console (`platform.claude.com/data-controls/compliance`), where the toggle is locked on. You can also call the Admin API's Get Compliance Settings endpoint and check that `state.type` is `enabled`.

*Resolution for an organization that can't turn it off.*

Take the request to your Anthropic account team or to Anthropic support (support.claude.com).

*Related symptom: Access Transparency events can't be read after a successful switch-off.*

This applies to an organization that is enrolled in Access Transparency and whose Compliance API is off. The events are still being recorded, but they're unreadable for now. Turn the Compliance API back on and the Activity Feed will return them.